**Q: Once our Owner sets up enterprise search, can Claude read everything in the company's systems when I ask it something?**

No. In the enterprise search project ("Ask Your Org," on Claude's Team and Enterprise plans), Claude can only access data that meets three conditions:

1. It comes from connectors, the integrations with your work apps, that you have individually added and authenticated to.
2. You have permission to view it in the original system.
3. It is potentially relevant based on your search queries.

So if you haven't authenticated to Google Drive, Claude can't access Drive files in your project. If you have, a Drive file that you lack permission to view remains out of reach.